Priya, a data engineer, set her project's coordinating conversation to skip every approval before leaving for lunch. When she returned, one piece of work was waiting on an approval prompt, and she had expected Claude to have answered it.

This is how threads behave in Claude Desktop on third-party (3P). A project chat is where Claude starts a thread, a task of the project, for each piece of work. A thread starts in the project chat's permission mode, with one exception: it never starts in **Skip all approvals**. Only the user answers a thread's approval prompts, so Claude in the project chat cannot approve on her behalf. With a project chat in **Manual**, for example, new threads start in **Manual** too. Priya has to answer the waiting prompt herself.